A junior mobile developer sees that his rating moved and wants to understand it before his review. A bare number tells him little; he needs to know what it was measured against and which pieces of work count toward it.

The Career Signals scope of the Find Your Great connector holds this. Find Your Great records a person's work, and its connector on the Claude marketplace lets Claude read whichever scopes, or data categories, the user grants on the consent screen. Career Signals covers evaluations, scores against the user's level, and the reasoning behind them. It also covers written day/week/month summaries and the dated evidence each score rests on, so a score can be traced to specific moments. After granting the scope, the developer can use the listing's sample question, "How are my evaluation scores trending?"